**Choosing an email at the Claude Console sign-in**

Hannah, a product designer, has three email addresses: personal, work, and an old university one. Her Claude Team login uses the work address. She now wants to experiment with calling Claude from code, and she is sitting at the sign-in screen wondering which address to type.

Anthropic's tip is to sign in to the Claude Console with the same email used for the Claude account, so Hannah should enter her work address. The Claude Console account is the one that accesses the Claude API, while a Claude account is one on the free, Pro, Max, Team, or Enterprise plan.

Reusing the address is allowed, and the accounts still operate independently. Since Team and Max plans include monthly Claude API credits, Hannah's plan has credits that are claimed by linking a Claude Console organization to it.